# Decision guide: which Claude Agent SDK resource answers which hosting question

Teams that run the Claude Agent SDK on their own infrastructure tend to ask the same few questions. Each one points to a different resource or feature.

**"Is there something I can deploy today?"** Yes, if your platform is Docker, Modal or Kubernetes. Anthropic's Hosting cookbook for the Agent SDK ships deployable code for those three. Open the `anthropics/claude-cookbooks` repository on GitHub and look in `claude_agent_sdk/hosting`.

**"How do I see what my agents are doing in production?"** Choose the observability export. The deployment can send OTEL (OpenTelemetry) traces, metrics and logs to a collector that you operate.

**"What did one session cost?"** Choose cost tracking, which accounts for tokens and cost session by session. This figure matters more than the container bill. Anthropic token cost typically exceeds container infrastructure cost by an order of magnitude or more. A minimally provisioned container runs at roughly $0.05 per hour, whereas one long agent session can spend dollars in tokens.

**"How do I stop a session from running on?"** The Agent SDK has no top-level session timeout. Bound the number of turns that the agent takes before stopping by setting `maxTurns` in TypeScript or `max_turns` in Python.

| Need | Choose |
| - | - |
| Code to deploy on Docker, Modal or Kubernetes | `claude_agent_sdk/hosting` in `anthropics/claude-cookbooks` |
| Traces, metrics and logs in your collector | OTEL export |
| Token and cost figures for each session | Cost tracking |
| A limit on agent turns | `maxTurns` or `max_turns` |